Omar, a game developer, is confused by an error that seems to report success and failure at once. His Claude Code turn ends with:

```text
API returned an empty or malformed response (HTTP 200) — check for a proxy or gateway intercepting the request.
```

Here is what happened. A streaming request failed, so Claude Code retried it without streaming. That retry got an HTTP success status, but the body wasn't a Claude API message. Commonly it is an HTML error page, an HTML sign-in page, an empty body, or JSON in some other format.

The usual source is a proxy, gateway, or network sign-in page answering in the API's place. Claude Code doesn't retry after this error, and the turn ends. Omar should look at what sits between his machine and the API, as the message suggests.